**Q: A colleague told me Claude Desktop on 3P has a single "telemetry off" key. What's it called?**

Your colleague is collapsing several keys into one. Claude Desktop on 3P (third-party deployments) splits telemetry blocking in two: `disableEssentialTelemetry` is "Block essential telemetry" in the app, and `disableNonessentialTelemetry` is "Block nonessential telemetry". A further key, `disableNonessentialServices`, is named "Block nonessential services". These managed-configuration keys are in the Telemetry & updates category, which also contains `deploymentOrganizationUuid`, shown as "Organization UUID". All four keys also work with the Admin Console, as the badge on each one indicates.